**Our channel is shared across an Enterprise Grid. I checked its workspace and `enabled` is false, so I'm safe to remove it from Claude Tag without Claude returning, right?**

Not on that evidence. A removed channel inherits whether Claude is on, and the usual precaution is to check the workspace's `enabled` setting through List Slack Workspaces with `include_inherited` set to `true`. For a channel shared across an Enterprise Grid, though, that check isn't enough to tell you Claude will remain off.

If Claude must stay off in such a channel, don't remove it. Keep the channel in Claude Tag and limit Claude in it instead. The Claude Tag API used for these calls is in beta and available only to Claude Enterprise organizations.